**Question:** My manager wants one number per variant from our Claude API eval, no plus-or-minus clutter. Each variant ran a single time. Any reason to push back?

**Answer:** Yes, on both counts. One rep (a single trial of the case set) gives a point estimate with no error bar, so nobody can tell how far the score would move on a second run. The runner has to support repeated trials, and each reported number has to carry an interval.

The interval decides whether a comparison says anything. When the gap between two variants is smaller than the run-to-run spread, the gap is not meaningful, however clean the two bare numbers look on a slide.